**Q: If a customer's encryption key gets disabled or their bucket breaks, Anthropic notifies them directly, doesn't it? It's their cloud account, after all.**

Usually not. For customers who get Enterprise Frontier Safeguards (EFS) through your platform, Anthropic's email generally goes to your organization. This covers a key that is revoked or disabled, and a bucket that fails its daily check.

Passing the news along is your job. When the customer is the one holding the affected key or bucket, tell them about the failure so that they can repair it in their cloud account. The email also shouldn't be your only signal: ask customers who hold their own bucket to verify that new objects continue to show up.